**We have both Schwab and Addepar connected. Will the estate-and-tax-brief skill ask me which one to use for account titling?**

It won't ask. Step 4 of the estate-and-tax-brief skill, in Anthropic's Claude for Financial Advisors plugin, is a defined route and not a question to the advisor. It reads every custodian, portfolio and alts platform whose tools Claude found and cross-checks their titling against each other. If two of those platforms contradict each other, that is Step 4's blocking conflict. The skill's other reads work differently: when more than one system could serve one of them, such as two CRMs, Claude asks the advisor which is the book of record.